File references in an Agent Skills `SKILL.md` use relative paths from the skill root, the directory that contains `SKILL.md`. The rule covers both documents to read and scripts to run. In the example below, a Markdown link points to a reference guide, and a plain path names an extraction script.

```markdown
See [the reference guide](references/REFERENCE.md) for details.

Run the extraction script:
scripts/extract.py
```